An export request specification, in the Claude for Manufacturing `onboarding` skill, describes an export that a plant needs to produce. It covers exact fields with types and units, format, naming, landing path, cadence, window and late-record handling. Claude is told to write one in the same setup run when the plant's exports do not exist yet, or when any one expected source is missing from the export folder, and not merely to list the absence as a gap. Further details are in `reference/interview.md`.